Visitors to a brewery's tour-booking page ask a bot short questions, each sent after the same lengthy FAQ text. The developer added a `cache_control` marker so the Claude API would reuse that text, but `cache_read_input_tokens` in the `usage` object reads zero on call after call.

When repeated requests share what should be an identical prefix and reads stay at zero, a silent invalidator is at work: something in the prefix changes without raising any error. Prompt caching keys on the exact bytes of the rendered prompt up to each marker, so a timestamp, a reordered JSON key or a different tool in the list is enough to break it.

The way to find it is to capture the rendered prompt of two requests and diff the bytes. The prompt renders in the order `tools`, `system`, `messages`, so all three belong in the comparison.